**`execute_and_log`: an audit wrapper for bash tool commands**

`execute_and_log` is an example Python wrapper through which an application routes every command that Claude requests with the bash tool. It writes the command to the log before running it and the first 200 characters of output afterward. A command that hangs or breaks the session has therefore already been recorded. The `session` argument is the application's persistent bash object.

```python
import logging

logging.basicConfig(level=logging.INFO, format="%(asctime)s %(message)s")


def execute_and_log(session, command):
    logging.info("command=%r", command)
    output = session.execute_command(command)
    logging.info("output=%r", output[:200])  # first 200 characters
    return output
```